**`allow_any_value` and the start of each run**

`allow_any_value` should be read fresh on every run of code that calls the Claude Admin API's beta project tag endpoints, never stored between runs, because an organization owner can switch it at any time. Each run should also begin by listing the organization's tag keys, and it should end right there if that request returns a `404` error:

```
GET https://api.anthropic.com/v1/organizations/apps/project_tag_keys
```